**What inputs does the service account removal call take?**

*I'm writing a small wrapper for removing a service account from a workspace with the Claude API. What do I have to pass?*

The Delete Service Account Workspace Member endpoint has two path parameters, both strings:

- `workspace_id` is the ID of the workspace.
- `service_account_id` is the ID of the service account.

They fill the URL `DELETE /v1/organizations/workspaces/{workspace_id}/service_accounts/{service_account_id}`. The endpoint also accepts an `anthropic-version` header, which is an optional string, for example `anthropic-version: 2026-10-21`. For authentication, your wrapper needs an OAuth access token with the `org:admin` scope, since Admin API keys are not accepted on this endpoint.